Kenji, a design student finishing a budgeting app, wants to see his settings screen on a folding phone. He opens the list of simulated devices beside his chat with Claude and finds only regular iPhones and iPads.

In the iOS Simulator pane of Claude Code Desktop, a public beta on macOS, he can create the missing device from that same list. He selects **Add simulator…** at the end of it and chooses an iPhone Duo device type.

Opening the iPhone Duo then works two ways: he switches the pane to it himself, or he names it in his request to Claude:

```text
Run the app on the iPhone Duo simulator and check the settings screen closed, half open, and open.
```

Both routes assume Claude Desktop v4.29.0 or later and Xcode 27.1 or later with its iOS simulator runtime.